**Q: How long should a tool description be? I'm calling `claude-opus-5-6` through the Claude API and worry that a full paragraph per tool is overkill.**

A paragraph is about right. Aim for at least 3–4 sentences in each tool's `description`, and go longer when the tool is complex. The description is by far the most important factor in tool performance. The more context it supplies, the better Claude (here `claude-opus-5-6`) can determine when to call the tool and how to call it. Spend those sentences on the tool's purpose, the situations where it should and shouldn't be used, the meaning of each parameter, and any caveats or limitations.